With a dataset attached in Claude and no clear idea of what figure to request, a scientist can let Claude propose options. The request asks what Claude could show "from this data that I might not know you can make" and calls for three ideas, "including 3D, animated or interactive figures." It also has Claude say, for each idea, "what I would see that I can't see now." This wording comes from lesson 33 of AI Fluency for Scientists (beta) on Claude Academy.